A procurement specialist receives a supplier's agreement that treats "all information of any kind whether or not marked as confidential" as secret, and she wonders how to push back. The `/triage-nda` skill in the Legal plugin of Anthropic's knowledge-work-plugins repository treats this as an overbroad definition of confidential information.

Its standard position limits confidential information to non-public information disclosed in connection with the stated purpose, with clear exclusions. Its redline approach, meaning the edit it proposes to the text, narrows the definition to two kinds of information. The first is information marked or identified as confidential. The second is information that a reasonable person would understand to be confidential given the nature of the information and the circumstances of disclosure.

The skill does not provide legal advice, so the specialist should have a qualified legal professional review the change.